The Claude API skill includes a latency command that developers run inside Claude Code:

```
/claude-api latency-optimize
```

Latency is the time a model needs to process a prompt and generate its output. The command measures where an application waits for the Claude API. It also tests changes that shorten that wait, with the condition that the quality of the output does not go down.